# Decision guide: decide it yourself or escalate it in MCP?

This guide is for role-holders in the Model Context Protocol project, following SEP-2148 (MCP Contributor Ladder, created 2026-01-15, Final status). The default is delegation: a decision belongs at the lowest appropriate level. That lets the project move quickly and saves Core Maintainer bandwidth for cross-cutting concerns.

**Is it a day-to-day matter in your scope?** If you are a Maintainer, a Working Group (WG) Lead or an Interest Group (IG) Facilitator, decide it.

**Are you unsure?** Make the decision at your own level and document it.

**Does one of the three triggers apply?** Escalate only when you are blocked, when the decision has project-wide implications, or when process explicitly requires it. Core Maintainers step in on escalation, on cross-cutting issues, and where required, namely spec changes and Maintainer approval. The Lead Maintainer steps in only on contested governance decisions or when Core Maintainers cannot reach consensus.

**Is it a technical disagreement?** The first stop depends on where it arose.

| Where | First escalation | Second escalation | Timeline |
| - | - | - | - |
| Pull request | Maintainer in scope | Core Maintainer | 5 business days |
| Working Group | WG Lead | Core Maintainer | 5 business days |
| Interest Group | IG Facilitator | Core Maintainer | 5 business days |

**What do you bring?** Write down the decision, the options considered and the points of disagreement. Present them to the escalation authority with a clear ask. That authority gives binding guidance, asks for more information, or escalates further if needed.